**Q: Isn't calling `startVideo()` all it takes to see myself on the page with the Zoom Video SDK?**

It is only the first step in the Next.js example from the Zoom plugin, a partner-built Claude plugin in Anthropic's knowledge-work-plugins repository. After `await stream.startVideo()`, the code gets the local user with `client.getCurrentUserInfo()`, calls `stream.attachVideo` with that user's `userId` and `VideoQuality.Video_360P`, and appends the returned element to a container div.

```tsx
await stream.startVideo();
const currentUser = client.getCurrentUserInfo();
const element = await stream.attachVideo(
  currentUser.userId,
  VideoQuality.Video_360P
);
containerRef.current?.appendChild(element);
```

`stream` is the media stream obtained from `client.getMediaStream()` after joining, `VideoQuality` is imported from `@zoom/videosdk`, and `containerRef` is the ref attached to `<div ref={containerRef} />`.